"Keep it quick, this is easy" is the line a developer added to the prompt that labels tickets for a parking payment app. Most messages are two sentences about a receipt or a refund, and there are a great many of them.

The Claude API has a request setting for this, called effort. Claude Haiku 5.5 at `low` effort handles simple, high-volume requests such as classification. In Anthropic's ticket routing example, the value goes inside the `output_config` parameter of the Messages API call, under the key `effort`. With the Python SDK:

```python
message = client.messages.create(
    model="claude-haiku-5-5",
    max_tokens=2048,
    output_config={"effort": "low"},
    messages=[{"role": "user", "content": classification_prompt}],
)
```

`client` is an `anthropic.Anthropic()` instance, and `classification_prompt` is the string containing the instructions and the ticket. A task requiring complex reasoning may call for the larger Sonnet model instead.